A user who attaches a screenshot midway through a cached Claude API conversation causes the cached message blocks to be invalidated, and deleting a picture from the prompt has the same effect. Location makes no difference, since the rule covers any place in the prompt. Cached tools and cached system content are unaffected. This is the images rule of Claude prompt caching, and it coexists with the fact that images themselves can be cached as user-turn blocks in `messages.content`.